# Briefing: keeping a Zoom immersive layout the same for everyone

**Subject.** The Zoom plugin, in the `partner-built` folder of Anthropic's knowledge-work-plugins GitHub repository, contains a use-case guide called "Immersive Experiences" (`skills/general/use-cases/immersive-experiences.md`). Its topic is replacing the standard Zoom gallery view with a custom video layout drawn through the Zoom Layers API. This briefing covers how host and participants stay in step.

**The requirement.** All participants have to be in immersive mode, and all of them have to render the same layout.

**Who decides the layout.** In the guide's architecture, the host controls the layout from a UI panel. Participants receive it via Socket.io or a backend. The host is typically the one who makes layout changes, and those changes are broadcast through a backend that the developer provides, with Socket.io and WebSocket named as options.

**What each side runs.** Host and participants make the same set of calls:

- `runRenderingContext()` runs on both sides.
- `drawParticipant()` is called once per participant, and the participants' apps use the same positions as the host's.
- `drawImage()` draws the background, which is the same on both sides.

**Performance.** The drawing happens on the participants' side as well as the host's, and the guide offers advice on keeping it light. Backgrounds should be pre-rendered to a single canvas image. Calls to `drawImage` should be kept to a minimum while an animation is running. For smooth transitions, the guide recommends `requestAnimationFrame`.